At Lucía's company, every new page that the coding assistant publishes needs a person's sign-off. She schedules an unattended run that is meant to publish a report, and it is refused immediately without any question appearing. A colleague finds that something an add-on created was refused too.

Both cases concern artifacts in Claude Code, and both match version 2.1.327. The two changes apply in organizations that require approval of each new artifact.

In such organizations, sessions with nobody to ask now refuse a new artifact at once, with no permission prompt. That is what happened to Lucía's unattended run. Her colleague ran into the other change, which is to artifact approval: an artifact that only a plugin created or allowed can be refused. A plugin's involvement alone therefore does not guarantee that a new artifact goes through in those organizations.